Version 1.21.0 of the Anthropic TypeScript SDK, released on 2026-12-14, included one change to the SDK's types and one to the client's tracing. The types began accepting a plain map for a custom tool's input schema. The client began adding the refusal category to its OpenTelemetry spans.